Some Workload Identity Federation rules have to be handled in the Claude Console rather than through the Claude API. A federation rule lets a workload trade its identity token for a short-lived access token, and the scope it grants decides where it can be managed. Developer or inference access to a workspace is available through the API, by setting the rule's `oauth_scope` to `workspace:developer` or `workspace:inference`. For organization admin access (`org:admin`), or any scope besides those two, open the Console.